**Strange one: our internal MCP hostname is on the allowlist, the agent saved fine, and yet its MCP tools are nowhere to be found. We run self-hosted Claude Managed Agents. What's happening?**

Check what the hostname resolves to. By default, a self-hosted Claude Managed Agents server connects to an allowed Model Context Protocol (MCP) hostname only at a public address. When the name resolves only to private addresses, the save succeeds but the agent's MCP tools are missing.

There are two fixes. For a name that you control in DNS and that resolves into `10.0.0.0/8`, `172.16.0.0/12`, or `192.168.0.0/16`, also list it in `mcp.private_hostnames`. Otherwise, add the IP address to `mcp.allowed_hostnames` and use it in the agent's URL. Apply the change in either case.